Plural to filter, singular to group: that is how data residency and speed are spelled in Claude Platform's legacy usage report.

```text
inference_geos[]=us      group_by[]=inference_geo
speeds[]=fast            group_by[]=speed
```

The left column narrows the report and the right column splits it. Five more filters share the bracket syntax: `models[]`, `service_tiers[]`, `context_window[]`, `api_key_ids[]` and `workspace_ids[]`. A Claude Console organization sends them as query parameters to `/v1/organizations/usage_report/messages`, the usage endpoint of the legacy Usage and Cost API.